**Q: I'm setting up an LLM gateway for our Claude Code users. Can I just make one key and give it to the whole team?**

Create a separate key for each developer at the gateway. An LLM gateway sits between Claude Code and your model provider, and per-developer keys give you two things that a shared key can't: you can attribute usage to the person who generated it, and you can offboard one developer without affecting anyone else.

There is one exception. If your developers will sign in with their company accounts instead of using gateway keys, you don't need to issue a key per person. In that case, issue a single key and use it to test the gateway.